A Pro, Max, Ultra or Team subscriber can ask Claude by voice to build a presentation, update a spreadsheet or draft a document, and go on chatting while the work gets done. That holds on Claude Mobile, Claude Desktop, the web and CarPlay. Users on the Free or Enterprise plan can hold spoken conversations but cannot hand off work this way, and it is also unavailable in Claude for Apple Watch. The feature is giving Claude tasks in voice mode.